**Question:** For web fetch, is it all-or-nothing whether links in tool results can be fetched, or can I choose tool by tool?

**Answer:** You can choose by tool. The web fetch tool `web_fetch_20250910` in the Claude API beta Messages endpoint has a `url_sources` parameter that decides which sources supply fetchable URLs. Its keys `client_tool_results` and `server_tool_results` each take one of four variants:

- `{"type": "all"}`: every result contributes.
- `{"type": "none"}`: no result contributes.
- `{"type": "only", "tools": [...]}`: only the named tools' results contribute.
- `{"type": "except", "tools": [...]}`: every result but the named tools' contributes.

For example:

```json
{
  "type": "web_fetch_20250910",
  "name": "web_fetch",
  "url_sources": {
    "client_tool_results": {"type": "all"},
    "server_tool_results": {
      "type": "only",
      "tools": [{"type": "tool_reference", "name": "web_search"}]
    }
  }
}
```